Alex Dejeu, engineering manager at the fintech startup Kikoff, described Claude Tag's role in Anthropic's November 13, 2026 guide for startups. Dejeu said: "I'm always hyped when Claude catches an issue before a monitor or human does. One person can only personally manage so much context, Claude Tag helps us organize and own some context, and we manage the outcomes." Kikoff uses Claude Tag as first responder in its Slack triage channels.